**From session ID to file list**

*All my handler has is a session ID. How does it learn which files to fetch?*

That ID is the lookup key. In a Claude Managed Agents (beta) self-hosted setup, your spawn script or `--on-work` handler, the code that runs when work is claimed, does three things:

1. It takes the session ID from the claimed work item.
2. It retrieves the session with `GET /v1/sessions/{session_id}`.
3. It reads the returned session's `metadata` field, spelled `Metadata` in C# and Go.

The references you stored at session creation, such as an S3 path or a commit SHA, are in that field. The retrieval step can't be skipped, because the work item itself has no metadata. With the references in hand, stage the files into the working directory before any tool runs.